A maintenance lead is running setup for the Claude for Manufacturing plugin on a Friday afternoon. The person who knows the commercial rates is on leave, and she wonders whether the whole thing has to wait until Monday.

It does not, because setup in the plugin's `onboarding` skill never blocks. Every group of questions can be deferred. When she defers the rates group, it goes on the gaps list, the record of what is still missing, and that entry names the skills that the missing information limits. The run then completes.

She finishes the session with a working setup and a clear note of which skills are held back until the rates are supplied. The phrase "update our labour rate" or "reconfigure" brings onboarding back later to fill them in.